An account executive ends most evenings catching up on the records and emails he postponed during the day. His manager asks him to find out how much of that work a tool could take over, and whether he would have to correct everything it produced.

Anthropic's case study on Attention reports figures for both questions. Attention is a platform of AI agents for sales that uses Claude as its reasoning engine. With Claude, Attention saved 10+ hours per week per rep on manual tasks. It also automated 90% of post-call administrative work, meaning tasks such as filling fields in the CRM (the customer-record system) and drafting follow-up emails. On quality, the case study says that customers described the accuracy as near-human. That description is the customers' own, and the 90% figure applies specifically to the admin that comes after a call.